**Q: Funny bug: our wrapper script logged the session owner as "null" and carried on happily. We pipe the decoded token into `jq -r`. What's the proper way to get who started the session?**

The `-r` flag alone causes that: a missing claim prints the literal string `null` and exits zero, which silently passes a bad value downstream. Use `jq -re`, which exits non-zero when the claim is missing.

For a wrapper script in a Claude Code self-hosted environment (public beta on Team and Enterprise plans), this command extracts the creator's identity from the session token:

```bash
"$CLAUDE_RUNNER_CLAUDE_BIN" self-hosted-runner decode-token | jq -re '.act.email // .act.sub'
```

It prefers the email address in `act.email` and falls back to the `act.sub` subject. That subject is `user:<id>` for a user, or `agent:<id>` when your organization's service identity created the session. `CLAUDE_RUNNER_CLAUDE_BIN` is the absolute path to the runner's own binary.